**The basic request record in preserved-thinking logging**

A request record for preserved thinking holds six basics for each Claude API call: the conversation id, the turn index, the number of thinking blocks the request replayed, the HTTP status, the error text when that status is 400, and the request id. Preserved thinking is the check, on models such as Claude Opus 5.5 and Claude Haiku 5.5, that ties each `thinking` block to the conversation that produced it. The Python test script `drop_block_probe.py` saves all of these values during a replay, and production telemetry should save the same ones.